**`PermissionDenied` and `retry: true`**

`PermissionDenied` is the Claude Code hook event for auto-mode denials. Its hook can return `retry: true` inside `hookSpecificOutput`, which tells the model it may retry the denied tool call:

```json
{
  "hookSpecificOutput": {
    "hookEventName": "PermissionDenied",
    "retry": true
  }
}
```

Claude Code ignores the field for no-verdict denials.